**How closely must the new device match the old one before I copy Claude Desktop data over? The user's account name is changing.**

The changed account name rules out a copy. With Claude Desktop on third-party (3P), a different OS user name or home-directory path stops Code sessions, scheduled tasks, plugins, and project folders from working. Use an export and import for this user.

When the name and path do match, the new device also needs:

* The same platform (macOS, Windows, or Linux) and CPU architecture
* A Claude Desktop version equal to or newer than the old one
* The same organization
* Whatever your configuration depends on for credentials, set up identically, such as a credential helper or other helper script, an AWS named profile, or a Google Cloud credentials file